**Two doors into raw response JSON: a short lesson for Java developers using the Claude API**

The Anthropic Java SDK deserializes each response into an instance of a Java class, such as `Message`. Sometimes you need the JSON underneath, and the way in depends on whether the property is documented.

For a property that the response class already models, use its underscore-prefixed method. The return type is `com.anthropic.core.JsonField`, which holds the raw value:

```java
JsonField<String> id = client.messages().create(params)._id();
```

An undocumented property is reached differently. `_additionalProperties()` returns a map from property names to `JsonValue` objects, and you look the name up as a key. `JsonValue` is imported from `com.anthropic.core`.

```java
import com.anthropic.core.JsonValue;
import java.util.Map;

Map<String, JsonValue> additionalProperties = client.messages().create(params)._additionalProperties();
JsonValue secretPropertyValue = additionalProperties.get("secretProperty");
```

In both snippets, `client` is an `AnthropicClient` and `params` is a `MessageCreateParams`.

A `JsonValue` can hold any JSON type, so the next job is finding out which one you have. Pass a `JsonValue.Visitor` to the value's `accept(...)` method. A visitor is an object whose methods correspond to JSON types, which lets your code branch on the type:

| Case | Visitor method |
|---|---|
| null | `visitNull()` |
| boolean | `visitBoolean(boolean value)` |
| number | `visitNumber(Number value)` |
| string | `visitString` |
| array | `visitArray` |
| object | `visitObject` |
| missing | `visitMissing` |

Any of these methods that you leave unimplemented delegates to `visitDefault`, which throws unless you override it.